**Q: I keep seeing "agent scope" in the @Claude troubleshooting guide. Am I right that it's a layer of settings tied to some part of Slack?**

Yes, that is correct. The `config-guide` skill in Anthropic's claude-tag-troubleshoot plugin defines an agent scope as an agent overlay bound to a specific Slack surface. An agent is @Claude's unit of identity and holds its configuration, and a scope lays further settings over it for one place. There are two kinds. A workspace agent scope applies to every channel in one Slack workspace. A channel agent scope applies to exactly one channel. For settings shared by all channels of a workspace, the workspace kind fits, while the channel kind suits settings meant for a single channel only.